**Q: An engineer just handed me an invention disclosure. Is there something in Claude for Legal that gives it a quick first look? And what about possible infringement?**

Both jobs are covered by the ip-legal plugin in Anthropic's Claude for Legal repository. For the disclosure, run `/ip-legal:invention-intake`. It gives an invention disclosure a first-pass screen on four points: novelty, obviousness, §101 and bar dates.

Infringement questions go to a separate command, `/ip-legal:infringement-triage`, which triages infringement across all four IP (intellectual property) rights.

```
/ip-legal:invention-intake
/ip-legal:infringement-triage
```

One is a screen and the other a triage. Like every Claude for Legal output, their results are drafts for an attorney to review rather than legal conclusions.